**Header names that can't be sent to an Inference hooks server**

A name beginning with `X-Anthropic-*` or matching the `webhook-*` signature headers is reserved, as are cookie headers, proxy headers, client-address headers like `X-Forwarded-*`, and request-framing headers like `Host` and `Content-*`. An underscore is also out, because names take `-` as the separator along with other standard HTTP token characters. Anything beyond printable ASCII is not valid in a value. These limits govern the **Custom request headers** that Claude Enterprise Inference hooks attach to verdict requests for an organization's AI security server.